`client.beta.sessions.archive` and `client.beta.environments.archive` in the Anthropic Python SDK clean up after a Claude Managed Agents run (beta). Wait until the session is idle, archive the session by its ID, then archive the environment. In this code, `wait_for_idle_status` is a helper imported from a `utilities` module, and `session` and `env` are the objects created earlier in the run.

```python
from utilities import wait_for_idle_status

BETAS = ["managed-agents-2026-04-01"]

wait_for_idle_status(client, session.id)
client.beta.sessions.archive(session.id, betas=BETAS)
client.beta.environments.archive(env.id, betas=BETAS)
```